**Q: New to MCP tasks. The server says my task needs input. Do I call the tool again with the answer?**

You answer through a separate JSON-RPC method, `tasks/update`. In SEP-2663, the MCP Tasks Extension proposal created 2026-04-27, its `params` have two fields: `taskId`, a string naming the task, and `inputResponses`, whose shape follows Multi Round-Trip Requests (SEP-2322).

```typescript
interface UpdateTaskRequest extends JSONRPCRequest {
  method: "tasks/update";
  params: {
    taskId: string;
    inputResponses: InputResponses;
  };
}
```

The server lists what it needs in the task's `inputRequests` field, with a key for each request. Every key that you send in `inputResponses` MUST correspond to an `inputRequests` key that is currently outstanding. SEP-2663 is Final and preserved as a historical record, and authoritative requirements are in the current MCP specification.